**Q: What won Most Creative Use of Opus 4.7, and what does it do?**

Virtual Puppet Theater won that prize at the Built with Opus 4.7 Claude Code hackathon. Full stack developer Rene Hangstrup Møller built it because he was intrigued by the spatial reasoning capabilities of Claude Opus 4.7. It runs in the browser and turns webcam video and voice into an interactive puppet show. One animated puppet mirrors the user's movements in real time, while a second, AI-driven companion puppet banters with the user. Spoken prompts can transform the scenery and spawn 3D props on the fly.